**Worked example: reviewing host entries for a ticketing MCP server**

An operator of self-hosted Claude Managed Agents is adding workload authorization grants (WAG, in beta), so that the server can obtain an OAuth access token for each agent. The MCP server is at `https://mcp.example.com/tickets`, and the authorization server's issuer is `https://login.example.com`.

Three destinations need their host and port allowed: the MCP server, the authorization server, and its token endpoint. The issuer URL and token endpoint share a host here, so two entries are enough:

```yaml
mcp:
  allowed_hostnames:
    - mcp.example.com:443
    - login.example.com:443
```

Before writing these lines, the operator considers what they expose. Any person who can save an agent or start a session can direct MCP requests at any path on those hosts and ports, not only `/tickets`. The `urls` list under `agent_identity.wag.authorization_servers` places no limit on that. So the operator asks both owners whether a service on a needed port trusts requests from the operator's network. Such a port must never be allowed. Both owners confirm that there is none; had either been unable to, the operator would have stopped.

The review of entries comes next. Both carry `:443`, which matters because a portless entry opens every port. Neither host is private in this example. A new private one under the operator's DNS control would also be named in `mcp.private_hostnames`, port omitted. Finally, the operator finds `CMA_MCP__ALLOWED_HOSTNAMES` set to an empty value. Even empty, it overrides the file, so the operator changes the variable as well.